# Reference card: system prompt text for scoping Claude Sonnet 5.5

Each entry pairs a Claude Sonnet 5.5 behavior with wording that steers it. Effort (`low` through `max`) is the main control over how much the model thinks.

**A. Extra files in the diff.** At every effort level, and more at higher ones, Claude Sonnet 5.5 tends to add tests, documentation, and small supporting files in your repository's style. The requested change stays close to the request. To limit extras, use this paragraph alone. At `xhigh` and `max` it cuts the additions and shrinks changes overall.

```text
When the work the user asked for is done and checked, stop and report. Don't add features, tests, files, docs, or refactors that weren't asked for. If you think one would help, mention it at the end instead of doing it.
```

**B. Premature check-ins on agentic coding at `low` or `medium`.** Test a higher effort level first. Otherwise place this before paragraph A, expect longer and costlier sessions, and retain your own rules about risky or irreversible actions.

```text
Keep working until everything the user asked for is done, and only stop to ask when you can't go on without the user or before a risky step.
```

**C. Self-started reviews at `xhigh` or `max`.** In coding tests at `max`, this text ended reviewer subagent launches and lowered session cost by roughly a third at unchanged quality. The main agent's own review rounds become rarer but don't disappear.

```text
When the work the user asked for is done and its checks pass, stop and report. Don't start extra rounds of review or hardening on your own, and don't launch reviewer subagents unless the user asked for a review. If you think a deeper review is worth doing, say so at the end.
```

**D. Building when ideas were wanted.** An open-ended request can lead Claude Sonnet 5.5 to begin a presentation, report, or video. State the wish for ideas in the request, or add:

```text
When the user asks for ideas, options, or a plan, give them that and stop. Don't start building or changing anything until they say to go ahead.
```